**Effects of archiving the operator service account**

An operator service account is the one account that bills customers for a Linked billing (beta) app. Archiving it has these effects until the app gets a new operator:

* Nothing can bill as the app.
* `auth.claude.com` refuses every code exchange, the final step of linking.

The Claude Console reports that the service account no longer exists and shows **Delete app**, which doesn't need to be clicked. If the app's default workspace is also archived, the Console can't select a new service account, so contact Anthropic support.